A help desk technician, Luis, gets a ticket from an analyst: "I already have Claude Cowork, so why can't I use Claude's browser extension?" Luis confirms her Cowork access is fine and assumes something is broken.

Her Cowork access doesn't settle the question. Claude in Chrome, the browser extension that lets Claude read, click, and navigate websites, has its own permission, separate from Claude Cowork. It doesn't inherit a user's Cowork access.

Luis should look at the two settings that control Claude in Chrome. The first is the organization-level toggle, which an Owner or Primary Owner of a Team or Enterprise organization manages in Organization settings > Claude in Chrome. The second is a per-role capability that admins can grant or withhold, and it applies to Enterprise organizations using custom roles. The analyst's browser also needs the extension deployed or installed.